An empty Amazon S3 bucket greets the developer of a screenplay-formatting tool a few minutes after she saved it as her workspace's destination. She wants to know where the data from her test calls went.

With Enterprise Frontier Safeguards (EFS, in beta), customer-owned storage keeps a workspace's Sealed Safety Data in the customer's bucket, but the change doesn't take effect right away. Until it does, new objects might not appear under `slab/` or `safeguards-data/slab/`, and Sealed Safety Data from that workspace's requests might go to Anthropic-managed storage. This is expected even when setup succeeded, which is why only test requests with no sensitive data belong in this period.

Claude Platform has one exception: an existing workspace on Legacy Zero Data Retention (ZDR) that gets its first bucket. Until the change takes effect, Anthropic retains no more of that workspace's data than on Legacy ZDR.